A translation agency adds new agents most months, and its document vendor's admin form asks which callers to allow. The developer would rather not return to the form after each addition.

When you register an issuer URL for workload authorization grants in Claude Managed Agents (beta, available by request), the MCP server's authorization server may also want agent IDs or a workspace ID.

With agent IDs, the list must include every agent that calls the server in a multiagent session. An inline agent uses the identity of the session's agent.

With a workspace ID, use the ID of the workspace where the sessions run. It covers every current and future agent in that workspace, which suits the agency if the vendor accepts one. It also means that any agent later added to that workspace is covered too.